**The `next` branch of anthropic-sdk-python**

`next` is a release branch in the public anthropic-sdk-python repository, and only automation writes to it. Release-please, the tool that prepares release PRs, runs on `next` and merges it into `main` at a release. The repository's CLAUDE.md tells contributors not to open a pull request against `next`, and not to merge or push to it by hand.